**Q: Does `completions.create` survive in version 1 of the Anthropic Python SDK? Deprecated is fine, I just need it to run.**

It does not survive. Code that calls `completions.create` breaks on the `anthropic` Python SDK 1.x, and so does code that uses the prompt constants `HUMAN_PROMPT` or `AI_PROMPT`. The 1.x release removed long-deprecated surface, and these calls have to be ported to the Messages API.

The port includes one decision that isn't mechanical: you have to choose a model for each ported call. Make that choice deliberately, and if you are doing the upgrade for someone else, tell them which model you picked, since the decision is theirs to own. Search the project for all three names before and after the port so that no call site is missed.